Two error statuses can come back from the production Zoom webhook server example: 401 Unauthorized when a request fails signature verification, and 500 Internal Server Error when any error is thrown and caught. The signature check comes second. Before it, a request with `event === 'endpoint.url_validation'` is sent to the Challenge-Response Check (CRC) function and answered there. This ordering belongs to the `app.post('/webhook', ...)` route in `webhook-server.md`, part of the Zoom plugin in the anthropics/knowledge-work-plugins repository.

```javascript
  } catch (error) {
    console.error('Webhook error:', error);
    res.status(500).send('Internal Server Error');
  }
```